`stop_reason` and `stop_details` drive refusal detection in the Anthropic Python SDK. A refusal means a safety classifier declined the request. This code for `claude-opus-5-6` tests `stop_reason` first, uses a default sentence if the details or explanation are missing, and reads `response.content` only in the `else` branch.

```python
client = anthropic.Anthropic()

response = client.messages.create(
    model="claude-opus-5-6",
    max_tokens=1024,
    messages=[{"role": "user", "content": "How do I prevent buffer overflows in C?"}],
)

if response.stop_reason == "refusal":
    details = response.stop_details
    explanation = details.explanation if details else None
    print(explanation or "This request was declined.")
else:
    for block in response.content:
        if block.type == "text":
            print(block.text)
```